**Q: My flight-booking MCP tool got a departure date in the past. Bad input means a protocol-level "invalid params" error, doesn't it?**

No. Model Context Protocol (MCP) specification 2026-07-28 treats input validation errors, such as a date in the wrong format or a value out of range, as tool execution errors. API failures and business logic errors belong to the same group. These are reported inside the tool result with `isError: true`:

```json
{
  "jsonrpc": "2.0",
  "id": 4,
  "result": {
    "resultType": "complete",
    "content": [
      {
        "type": "text",
        "text": "Invalid departure date: must be in the future. Current date is 08/08/2025."
      }
    ],
    "isError": true
  }
}
```

The text is actionable feedback that a language model can use to self-correct and retry with adjusted parameters. JSON-RPC errors cover protocol errors: unknown tools, malformed requests and server errors.